A tabletop role-playing app sends Claude dice-rolling tools, a rulebook, campaign lore that changes weekly, and the running session log. Its developer marked only one spot for reuse, fearing that every extra marker would appear on the invoice.

In prompt caching on the Claude Messages API, that marker is a `cache_control` breakpoint on a content block, and breakpoints cost nothing. A request can define up to 4. They decide which sections can be cached independently, so the rulebook and the lore can each end with one.

The bill has three parts. Cache writes, charged when new content is stored, cost 25 percent more than base input tokens for the 5-minute TTL (the entry's lifetime). Cache reads, charged when stored content is used, are priced below base input at a rate that differs by model. Uncached content is billed as regular input tokens.